On an online tutoring platform, two tutors are both called Alice, and the developer has started squeezing account numbers into credential-store names to tell them apart. Claude Managed Agents (beta) has a cleaner place for that. A vault, the object holding MCP server credentials, can carry metadata such as an ID from the platform's own user table.

In the Anthropic Java SDK, each entry is added with `putAdditionalProperty` on `VaultCreateParams.Metadata.builder()`, and the value is wrapped in `JsonValue`:

```java
import com.anthropic.core.JsonValue;
import com.anthropic.models.beta.vaults.VaultCreateParams;

var vault = client.beta().vaults().create(VaultCreateParams.builder()
    .displayName("Alice")
    .metadata(VaultCreateParams.Metadata.builder()
        .putAdditionalProperty("external_user_id", JsonValue.from("usr_abc123"))
        .build())
    .build());
```

The display name stays readable, while `external_user_id` records which tutor account the vault belongs to.